**Python call to push a new version of an existing Claude custom skill?**

Use `client.skills.versions.create` in the Anthropic Python SDK. It takes two arguments: `skill_id`, which identifies the custom skill you uploaded earlier, and `files`, which you build from the skill's local directory with `files_from_dir`.

```python
from anthropic import Anthropic
from anthropic.lib import files_from_dir

client = Anthropic(api_key=API_KEY)
version = client.skills.versions.create(
    skill_id=skill_id,
    files=files_from_dir(skill_path),
)
```

Here `skill_path` is the path of the folder that holds the skill's files. The skill must already exist, since the call adds a version to it. In SDK 2.x the Skills API is generally available, so `client.skills` needs no beta header.